**Listing test prerequisites for sign-up from your connector**

Sign-up from your connector is a beta feature in which Claude offers **Continue with Claude** in a dialog box to people who add your connector. Its check on the live listing needs a Claude account on a Free, Pro, Max, or Ultra plan that has neither the connector nor an account in your product. The browser must not be logged in to your product. Add the connector from the listing, click **Continue with Claude**, and complete the connection. Expect the pages that the connector's test page showed.